A museum audio-guide company generates tour scripts in a single-tenant deployment for each museum. Its hosting setup may leave `ANTHROPIC_API_KEY` in the environment, and the developer wants certainty about which credential leaves the process.

How the token reaches the client decides this. In Linked billing, a feature of the Claude Platform OAuth beta, every linked customer has an OAuth access token that bills that customer alone. An Anthropic SDK client that receives this token as its authentication token at construction sends the token and nothing else, even with the key set nearby. An SDK client that picks the token up from `ANTHROPIC_AUTH_TOKEN` behaves differently and sends the key instead, as does the `ant` CLI. The developer therefore passes the museum's token when building the client, and still unsets `ANTHROPIC_API_KEY` wherever a customer's token is used.